At month's end, a service for apartment rental agencies rewrites thousands of listings with Claude. It first measures each prompt's size in tokens, then submits everything as one big asynchronous job covering all agencies. Now the developer wants Anthropic to see each agency's work separately.

Each agency needs a Claude API user profile, identified by a `uprof_` ID. Token counting requests and Message Batches requests accept that ID just as Messages requests do, in the `anthropic-user-profile-id` header.

The single big job is the problem. A batch's header applies to every request inside it, so one batch can name only one end customer. Group the listings by agency, create a separate Message Batch for each, and send that agency's ID as the batch's header. Never mix agencies in one batch. Send the matching header on the token counting calls too.